A fund accountant finds that some mispriced swaps belong to a period the team has already locked in TRES Finance. She asks what happens when the repricing reaches them. Under the error handling of the tres-asc845-swap-reprice-skill, part of the TRES Finance plugin for Claude Code, Claude warns the user when a subtransaction is in a locked period. The user must then follow three steps:

1. Unlock the period via `deleteLockedPeriod`.
2. Apply the changes.
3. Re-lock the period via `createLockedPeriod`.

The skill also prepares for this case in how it writes values. It has Claude run the `setManualFiatValue` mutation one subtransaction at a time instead of in a batch, so that locked-period errors can be handled gracefully.